# Broken text selection or scrolling in Claude Code over SSH or in tmux

Scrolling and copy/paste sometimes stop working when Claude Code runs in tmux or through an SSH connection. The cause is that mouse events are captured by the terminal UI. Holding Shift during selection gets around it, and tmux can also be configured so that mouse events pass through. A third route avoids the mouse altogether: `/copy` for the last response, which lands on the clipboard, and `/export` for the full conversation, which is saved to a file.